Neither tab looks right to a developer at a school-bus routing company. The incident commands are labeled Helm and Docker Compose, but his team applies manifests with Kustomize. The affected workload is the stack for a compromised MCP tunnel in Claude Enterprise.

Unless a step says otherwise, four defaults settle which commands fit:

- **Argo CD or `kubectl apply`, including Kustomize:** follow the Helm instructions wherever the tool has none of its own.
- **Helm:** commands use `values.yaml` and the name `mcp-tunnel`.
- **Another install name:** put it in place of `mcp-tunnel` in each of that install's steps and commands, including linked procedures.
- **Docker Compose:** commands run in the install's deployment directory.

He follows the Helm path and watches for tool-specific notes. The step that stops the stack has one: `kubectl apply` installs leave out the `helm uninstall` line.